Long before his team adopted Terraform, Daniel, a site reliability engineer at a media company, had set up an access group in the Anthropic organization. Now he wants Terraform to manage that same group instead of making a second one.

Import handles this. The `anthropic_rbac_group` resource in the Anthropic Terraform provider (public beta) supports bringing in an existing RBAC Group, a role-based access control group, by its ID. Given a resource block such as this one:

```terraform
resource "anthropic_rbac_group" "example_rbac_group" {
  name = "Engineering"
}
```

Daniel runs the `terraform import` command with the resource address followed by the group's ID:

```shell
terraform import anthropic_rbac_group.example_rbac_group '<rbac_group_id>'
```

He swaps `<rbac_group_id>` for the real ID. The ID is what identifies the group here, and names on this resource are not uniqueness-enforced.